Server tools on the Claude API, such as web search, run inside a server-side sampling loop that is capped at 10 iterations by default. A turn that hits the cap comes back unfinished. Unless the request enables Resumable Messages (beta), the application resumes it by putting the response content, without edits, into the conversation as an assistant message and resending. In Python, the step is:

```python
messages.append({"role": "assistant", "content": response.content})
```

The Messages API marks these unfinished turns with the `stop_reason` value `pause_turn`.